No agent ID or environment ID appears anywhere in the deployment of Field monitor, a Claude Managed Agents quickstart. The file refers to both by relative path instead, each quoted and starting with `./`. The markdown agent definition is `"./agent.md"` and the environment is `"./environment.yaml"`. The keys that receive these paths are `agent` and `environment_id`:

```yaml
name: Weekly field digest
agent: "./agent.md"
environment_id: "./environment.yaml"
```